Building a data room from Claude involves the room, its folders and its documents, and named tools cover each part. Documents are handled by `list_dataroom_documents`, `attach_dataroom_document` and `detach_dataroom_document`. Folders have `get_dataroom_folder`, `create_dataroom_folder` and `delete_dataroom_folder`, while `get_dataroom`, `create_dataroom` and `delete_dataroom` apply to the room as a whole. All nine appear among the tools of the Papermark plugin in the Claude marketplace, where a data room is a secure workspace for deal teams.